An operations engineer at a solar-panel installer writes no application code, yet two Claude chores fall to her. She wants to try requests from a terminal and drop them into shell scripts. She also wants the company's workspaces and agents described in files rather than set up by memory.

Anthropic has four kinds of official tooling for the Claude API. Two are the client SDKs and the framework libraries and integrations. The other two match her chores:

- The `ant` CLI is a command-line tool meant for shell scripting and interactive use, which covers the terminal experiments and the scripts.
- The Terraform provider, named `anthropics/anthropic`, manages Claude Platform resources such as workspaces and agents as code. It is declarative, so she describes the resources that should exist.

She uses `ant` to make calls and the provider to keep resources defined.